An instance of `MessageContentAggregator` gathers stream events in the Claude API C# SDK while an `await foreach` loop reads them. It is attached with `.CollectAsync(aggregator)`. The loop stays free to display output live, and the complete `Message` is available afterward from that same single request.

```csharp
var aggregator = new MessageContentAggregator();
await foreach (RawMessageStreamEvent streamEvent in client.Messages.CreateStreaming(parameters).CollectAsync(aggregator))
{
    if (streamEvent.TryPickContentBlockDelta(out var delta) &&
        delta.Delta.TryPickText(out var text))
    {
        Console.Write(text.Text);
    }
}
Message message = aggregator.Message();
```

For `client.Beta.Messages`, the counterpart is `BetaMessageContentAggregator`.